In the settings form of a seed distributor's reporting job, the "organization" field is marked optional. The developer wonders whether a blank value is ever a problem when the job reads add-ons and outside tools from Claude Enterprise.

It depends on the Compliance Access Key. Reads in the Admin API's Plugins API and Connectors API accept an `organization_id` query parameter, a linked organization's UUID or its `org_`-prefixed ID. A key with no organization of its own must pass it on every read, so for such a key the form should require the field. A key restricted to one organization reads only that organization, so the field can't widen its reach.

These reads need `read:compliance_org_data` and work while the Compliance API is on. Connectors API calls (beta for Claude Enterprise, not available with HIPAA readiness enabled) also need `anthropic-beta: ce-connectors-2026-09-16`.